**Disconnecting a single Claude Desktop session from other devices**

Suppose one Claude Code session in the Claude Desktop app connected to your other devices as it started, and you want only that session disconnected. Typing `/remote-control` in its prompt box won't disconnect it directly: the connection stays on, and you see `Remote Control is already on. This session connected automatically when it started.` That message carries a **Turn off** action, which does end the connection when clicked. The other way to take one session off your devices is to turn off that session's **Remote Control** switch.